**How many flat rounds end a hill-climb?**

Two rounds without meaningful progress do not show that an eval score has stopped moving. An autonomous hill-climb on a Claude app therefore waits for three or more rounds in a row (K >= 3) in which the target gains less than a chosen amount, delta. It also halts when a guardrail, one of the other recorded metrics being held steady, worsens by more than noise. These two exits make up the "until plateau" option in `/claude-api hillclimb`.